**Q: My desktop is a disaster. Can Claude sort files by what's actually in them, or does it only go by filename?**

Claude can organize by contents. Once you give it access to your desktop through the Claude Desktop app, it sees the same clutter you see: loose screenshots, project folders whose names no longer mean anything to you, and downloads that never got filed. It reads through all of it and sorts the items into a clean folder structure based on what they contain. When the task finishes, you get a tidier desktop along with a summary that tells you where each kind of file went.